**We copied Anthropic's low-effort-then-retry recipe and saved less than the 40% reported. Did we do something wrong?**

A different result doesn't prove a mistake. The figures that Anthropic reports for balancing Claude cost and intelligence come from internal benchmarks, and they are directional, not guarantees. They show which way a lever tends to push and when it pays. Anthropic's own numbers vary widely by workload: cost without prompt caching was 1.7 times the cached cost for Claude Haiku 5.5 on short Claude Managed Agents sessions and 7.3 times for a Claude Sonnet 5.5 triage agent. Measure each lever on your own workload, using cost per completed task, and plan from those results.